**Code review: upgrading a Claude integration to the C# SDK v13**

The pull request moves the `Anthropic` package to 13.0.0, the first release on Claude API version `2026-10-21`.

**Comment 1: the tool-use check.**

```csharp
if (block.Type.GetString() == "tool_use") { }
```

Here `block` is a `ContentBlock`, a union class, meaning that it holds one of several variants. Its `Type` was a `JsonElement` in v12. It is now an `ApiEnum<string, T>`, where `T` is a new enum with one member per variant. Please compare against the enum:

```csharp
if (block.Type.Value() == ContentBlockType.ToolUse) { }
```

`RawMessageStreamEvent.Type` changes the same way, so search the streaming code too.

**Comment 2: the log line that prints block types.** Use `block.Type.Raw()`. It returns the string, even for a value that this SDK version has no enum member for.

**Comment 3: the memory command handler.** Not every union is distinguished by `Type`. A few use `Name` or `Command`, and those properties also became `ApiEnum<string, T>`. `BetaMemoryTool20250818Command.Command` is one, so any code treating it as a `JsonElement` needs updating.

**Comment 4: revert the edit to `TextBlock.Type`.** `TextBlock` is a variant class and not a union. Its `Type` remains a `JsonElement`.

**Comment 5: sampling settings on the chat adapter.** The code obtains an `IChatClient` with `AsIChatClient()` and sets `ChatOptions.Temperature`. In v13 these adapters ignore that property, along with `ChatOptions.TopK` and `ChatOptions.TopP`. I suggest deleting the assignments so that nobody assumes they take effect.